By late afternoon, a regional sales manager realizes that most of his day went into reading threads, correcting a shared document, and repeating one update in three apps. His vice president has an assistant for such chores, and he wonders whether any tool was designed for people who don't. Anthropic gave this gap as its reason for building Claude Duet, a proactive agent for work that left research preview on December 10, 2026. In Anthropic's account, much of the workday goes into keeping track of what's happening, updating documents, and communicating across different apps. Senior executives often have staff to help with that work, while most people handle it themselves. Anthropic said it built Claude Duet to be a partner in that work, so that more people can make room for the decisions and projects that matter most.